Two weeks into a new job, a backend developer is asked why a delivery-tracking service has slowed down. The previous owners tagged their telemetry with attributes of their own invention, and she doesn't know what the fields are called or which values they hold. Any query she wrote now would rest on guessed names.

The groundcover plugin for Claude includes a component named `discovery` for this stage of the work. According to its marketplace listing, it discovers groundcover fields, values, entities, metrics and signal shape before a precise read-only query is written. The order matters: finding out what the data contains comes first, and the query follows.

The listed uses include unfamiliar data, custom attributes and infrastructure-specific telemetry. Her case matches the first two directly, since the data is new to her and the attributes were defined by another team.